# Who owns what: assigning the work for Claude connector sign-up

Before a team lets new users sign up with Claude from its connector (a beta feature), several prerequisites need a named owner. One way to divide them follows.

**Claude Console administrator**
- Holds the Admin role in the team's Claude Console organization, which the setup requires.
- Arranges that, for testing and review, a Console Admin manages the connector's listing on claude.ai with the same Claude account.
- Reads **Who can link** on the OAuth app's **Settings** tab. With **Test users only**, the task is to add the test users. With **Limited to your organization**, the task is to open the app to other people, and colleagues deserve notice first: members who aren't test users can lose sign-in until Anthropic approves the app.

**Web owner**
- Provides a homepage on a domain that the team can prove it controls.

**Identity owner**
- Confirms that the team controls its authorization endpoint and its login page. Hosting them with a vendor is allowed, but control must stay with the team.
- Supplies a permission screen, the page on which a person allows an OAuth client, such as Claude, to access their account with the team's product.

**Infrastructure owner**
- Gives the authorization server a way to authenticate as the OAuth app when that app is a confidential client. A client secret is one way, and client assertions from AWS, Google Cloud or Kubernetes are others.
- Works with the administrator to set up client authentication so that it also accepts the authorization server.

The last role always has work when the product has no sign-in with Claude yet, because the app created in that case should be a confidential client.